**`${VAR}` in managed-mcp.json servers on third-party Claude Desktop deployments**

*Q: With `isLocalDevMcpEnabled` set to `false`, any local server in Claude Code's `managed-mcp.json` that contains a `${VAR}` gets stopped, doesn't it?*

It depends on where the variable sits. Claude Desktop v3.1623.4 (2026-10-22) changed, for third-party deployments, which servers in `managed-mcp.json` are stopped by `isLocalDevMcpEnabled` set to `false` or by `allowedPluginMcpServers`.

From that release, a local MCP server that uses `${VAR}` only in its `env` values runs. A server with a variable in its command or in its arguments is still stopped. If one of your local servers in that file isn't running under either key, look at its command and arguments for a variable. Variables confined to `env` values no longer cause the stop.